Priya, a test engineer, already has browser scripts written in Playwright. She wants a browser running in the cloud that her own code can drive step by step, without handing the task to an agent that decides the clicks.

The TinyFish plugin for Claude offers this alongside its web agent. For direct control, TinyFish can open a headless cloud browser session, that is, a remote browser without a visible window, with CDP access. CDP access is the connection through which automation tools control that browser, and the TinyFish listing names three such tools: Playwright, Puppeteer, or Selenium. Priya's Playwright scripts are therefore among the named options, as a colleague's Puppeteer or Selenium scripts would be. The plugin's tool list includes `create_browser_session`.